Claude for Legal, Anthropic's repository of legal agents and skills, includes MCP connectors in two groups. The general productivity group covers Slack, Google Drive and Box. The legal-specific group covers Ironclad, DocuSign, iManage, Everlaw and CourtListener, and the README ends that list with "and more," so those five named systems are not the complete set.